Supported file types in Claude Managed Agents (beta) include three everyday groups. Source code covers `.py`, `.js`, `.ts`, `.go`, `.rs` and others. Data files cover `.csv`, `.json`, `.xml` and `.yaml`. Documents cover `.txt` and `.md`. An agent can work with each of these once the file is mounted in its session's sandbox, and since any file type is supported, these extensions are examples from a wider set.